**One day, two runs: a reg-feed-watcher timeline**

This sequence follows the reg-feed-watcher skill, from the regulatory-legal plugin in Anthropic's claude-for-legal repository, through a hypothetical day.

**Morning, classification.** Pulled items are matched to the materiality threshold in `~/.claude/plugins/config/claude-for-legal/regulatory-legal/CLAUDE.md`. Final rules usually rank "always material". Guidance is review-worthy. Proposed rules (NPRMs) usually are too, and their comment deadlines are always logged. Speeches, blogs and statements become FYI or are skipped, depending on the threshold.

**Morning, logging.** A Request for Information, a pre-rule item, has its deadline recorded in `comment-tracker.yaml` with `item_type: RFI`; an Advance Notice of Proposed Rulemaking would get `item_type: ANPR`. The marker separates these from compliance gaps, so they stay out of the gap tracker. The `gap-surfacer` skill applies the `comment-decision` `gap_type`, or doesn't ingest them if the team routes them separately.

**Morning, digest.** "Regulatory Feed Check — [date]" lists period, feeds checked and items found, then a Bottom line with gaps needing action and the top 3. The 🔴 Always material entries each recommend policy-diff, followed by 🟡 Review-worthy and a titles-and-links 📝 FYI list. The new last-check timestamp and the count of NPRMs with open comment decisions come after, pointing to `/regulatory-legal:comments`.

**Morning, file.** The Markdown copy mirrors the chat, keeping the work-product header, source tags and verify-citations footer. The skill names the path and suggests sharing it as-is or converting it with Pandoc:

```
pandoc <path> -o <path>.docx
```

**Afternoon, ad-hoc check.** Today's file exists, so new results are appended beneath a timestamped subheader and the morning digest survives. Should the write fail because of permissions, disk, or a missing directory the user didn't authorize creating, the skill delivers chat-only output and says so openly.